"How Anthropic secures its AI-native software development lifecycle," written by Anthropic Deputy CISO Jason Clinton and dated July 21, 2026, names three threats that Anthropic's software development lifecycle (SDLC) controls are designed against. The first is a compromised or prompt-injected agent introducing a malicious change. The second is supply-chain and dependency poisoning that an agent ingests as trusted input. The third is the more familiar classes of application vulnerability, now arriving at higher volume. Clinton states that every control in the article maps to at least one of the three.